**Q: An older script on my team fetches tunnels from `/v1/organizations/tunnels/{tunnel_id}`. I'm writing a new service, so I'll just copy that path, right?**

Don't copy it. `GET /v1/organizations/tunnels/{tunnel_id}`, the Admin API's Get Tunnel endpoint for reading one MCP tunnel, is deprecated and has been superseded by `/v1/tunnels` on the Claude API. A new service should be written against `/v1/tunnels` from the start, sending the `anthropic-beta: mcp-tunnels-2026-06-22` header and a WIF token that carries the `workspace:manage_tunnels` scope.

Your team's older script keeps working for the length of the migration window, but the organization-level endpoint will be removed after that. Copying its path into new code would mean migrating that code later as well.